**Can't find the pasted token on this tunnel's page?**

A setup token absent from one Claude Enterprise MCP tunnel's page may belong to a different tunnel, whose page shows it. Whatever credential was stored as the setup token in error, it still works. Before having an API key or token revoked, check what else depends on it, since those uses end with it. One kind is exempt from revocation: for a connect token in use by an install, the right procedure is to replace the connect token. Research preview tunnels follow this from release 3.0.0.